**Local MCP servers in a Claude Desktop export zip file**

A Claude Desktop export zip file for Claude for Government includes the commands and arguments of the local MCP servers you added under **Settings > Developer**, if your organization allows those servers. On the new computer, click **Add** only if you recognize every command, because the servers start right away. Then enter each server's environment variable values again.